To receive a mixed stream of 16kHz mono PCM audio in 20ms chunks from Zoom RTMS, the example media handshake in the Zoom plugin's RTMS lifecycle guide (anthropics/knowledge-work-plugins) uses numeric codes. RAW_AUDIO is `content_type: 2`, 16kHz is `sample_rate: 1`, mono is `channel: 1`, L16 PCM is `codec: 1`, the mixed stream is `data_opt: 1`, and 20ms chunks are `send_rate: 20`. These six values form the `audio` object inside `media_params`. The same handshake requests audio together with transcript through one top-level field:

```javascript
media_type: 9,                // Audio + Transcript
```